File-based delivery and token providers are the two ways the Anthropic SDK obtains a JWT-SVID, the signed SPIFFE token exchanged for Claude API access. In the first, the spiffe-helper sidecar keeps the token in a file that the SDK reads; it takes the least code and works in every SDK language. In the second, you pass the SDK a provider that fetches the token from the SPIFFE Workload API, so spiffe-helper is unnecessary. That route needs a Workload API client library in your language, and Python (py-spiffe) and Go (go-spiffe) have mature ones. Java's SDK accepts no provider.